Before any research begins on a competitive analysis, Claude is directed to learn what decision the work serves: product strategy, sales enablement, investor/board materials, or feature prioritization. It also asks whether the user wants a full product comparison or a look at a specific feature area, pricing/packaging, go-to-market, or positioning, and which competitors or feature area are in play. These three questions form "Scope the Analysis", step 1 of the competitive-brief skill in the product-management plugin from anthropics/knowledge-work-plugins.